**Compaction waits for the current turn in the Ruby tool runner**

A turn in progress is not interrupted by compaction, the replacement of a conversation's messages with a summary. In the Anthropic Ruby SDK's beta tool runner, tool calls run to the end of the turn, and a `pause_turn` turn is resumed and finished, before any summary is requested. After that, the API's compaction response takes the place of the runner's messages and the loop continues. Should no summary come back, the messages stay untouched and a warning is printed. This deferred work is what `#compact_before_next_turn` schedules under the `compact-2026-09-04` beta.